**An unexpected prompt or denial right after leaving auto mode**

You may be asked to approve an action in Claude Code just after changing permission modes, even though the auto mode classifier, the model that judges actions on your behalf, was already checking it. If you moved to `dontAsk`, the action is denied automatically instead of prompting. The reason is timing: the check hadn't finished, and the mode you chose wouldn't have asked for that verdict, so Claude Code throws it away. This is how a mode switch during a pending classifier check is handled.